Kenji maintains a plugin for Claude Code and follows a colleague's advice to set up evals for it. He runs `claude plugin eval init`, and the command exits 1 before doing anything:

```text
`plugin eval` is currently in early access
```

He starts looking for a waitlist, but the fix is an update. The message means his Claude Code build is older than v2.1.269, the first version in which the command is generally available. `claude plugin eval` gives the same message on such a build. He checks his version and updates:

```bash
claude --version
claude update
```

Then he runs the command again in a fresh session. A different message, "`plugin eval` is currently unavailable", has another cause: Anthropic has switched the command off server-side.